Sessions on a Claude Code self-hosted runner execute as the same OS user as the runner, so that user must have no write access to the directory holding the idle-hold file or to any directory above it. A local directory like `/var/lib/claude-hold`, mode `755`, owned by `root` or another account that isn't the runner's, is the intended setup. A regular file inside it is what you pass to `--hold-idle-file`, the flag (v2.1.311 and later) that holds idle sessions while the host touches the file. Self-hosted environments are a Team and Enterprise public beta.